Halfway through setting up a tool that tags customer emails with Claude, Dev realizes he has no idea whether his account has any money behind it for API calls. He clicks around looking for a balance.

The Billing page of the Claude Console is where he finds the answer. API credit is checked there, and if the account has none, it is added on that same page. Dev's Claude subscription doesn't settle the question, since Anthropic API use is billed separately from a Claude plan. If he has a Max, Ultra, or Team plan, it includes monthly API credits that he claims by linking a Console organization to the plan. Without credit, his requests to the Anthropic API fail.